Intake triage, regulatory monitoring and exec updates were encoded once and shared with a whole team at Anthropic in the form of a Claude Cowork plugin, meaning a curated, admin-provisioned bundle for a department. This is Anthropic's Legal plugin. The guide "Deploying Claude across your organization" cites it to show Level 4, the top of its five-level maturity model for Cowork adoption.